**`ExitPlanMode()` in headless Claude Agent SDK applications**

`ExitPlanMode()` is a tool that is only relevant in interactive mode. The Claude Cookbook chief of staff agent notebook, published September 12, 2025 and configured with `claude-opus-5-5` on the Python SDK, reported that plan mode (`permission_mode="plan"`, planning without execution) was not yet fully adapted for headless SDK applications, because the agent tried to call this tool anyway. The suggested remedy was a follow-up query with this setting, letting the agent execute its plan in context:

```python
continue_conversation=True
```